"I want one button that asks what the action items were," a construction project manager tells Amara, who writes the firm's Windows meeting tool. Some of the people pressing it will not yet be allowed to ask.

With the Zoom Meeting SDK for Windows, questions to AI Companion go through AI Query's `IMeetingSendQueryHandler`, which the app receives in `onQueryStateStarted`. Sending depends on a privilege, so the partner-built Zoom plugin's AI Companion example checks `CanSendQuery()` first. When that returns true, the app passes the question to `SendQueryQuestion()` as a wide string, written with the `L` prefix. Otherwise it needs to request the privilege, which it does with `RequestSendQueryPrivilege()`.

```cpp
if (pHandler->CanSendQuery()) {
    pHandler->SendQueryQuestion(L"What were the main action items?");
} else {
    pHandler->RequestSendQueryPrivilege();
}
```

In this snippet `pHandler` is the `IMeetingSendQueryHandler*`, already checked for null.